**Model switches refused for the rest of a session on Claude Code before v2.1.260**

On releases older than v2.1.260, a failed plugin load could leave a Claude Code session unable to change models. Claude Code made a single retry of the load, and after that it turned down subsequent switches in the same session. This happened even to users whose organization managed no plugins at all. If you run one of these releases, restart the session so the plugins load afresh. The refusal concerned PreModelSwitch hooks, which approve model changes, and it was worded `plugin hooks could not be loaded, so PreModelSwitch hooks could not be checked; see the debug log`.